Tomasz added his alerting server to his project's `.mcp.json`, started Claude Code as usual, and triggered a test alert. The session showed nothing.

What he wants is a Claude Code channel, an MCP server that pushes events into a session that is already running. Channels are in research preview, and an entry in `.mcp.json` isn't enough for a server to push channel messages. On every plan and with every supported authentication method, no channel runs until the user opts it in for that session with the `--channels` flag. For an approved plugin such as the fakechat demo, the launch looks like this:

```bash
claude --channels plugin:fakechat@claude-plugins-official
```

The opt-in is per session. During the preview, `--channels` accepts only allowlisted plugins, so a server Tomasz built himself is tested with `--dangerously-load-development-channels` instead.